A `delivery` object on a `user` message describes how that message arrived in a Claude Tag session and, where the information was recorded, who sent it. Claude Enterprise organizations see it in transcripts from the Compliance API remote session endpoints. It accompanies most, though not all, of the messages that come in outside a person's turn, meaning messages from other Claude sessions and Slack posts written by other bots.